The Claude Code Review analytics dashboard at claude.ai/analytics/code-review is divided into five sections. PRs reviewed by Code Review counts reviewed pull requests per day. Code Review cost reports spend so far this month. Code Review feedback counts comments auto-resolved after a developer addressed the issue. Code Review findings gives daily finding counts by severity level. Repository breakdown lists per-repository counts with estimated cost and a per-PR view.